**Sensor trace patterns in Claude for Manufacturing's breakdown-diagnosis skill: which ones, and what do they mean?**

The skill's reference names three shapes in the sensor data from before a failure, each with what it typically means. A steady climb points to progressive wear, such as a bearing, tool or belt. A step change suggests that something discrete happened: a part let go, a setting changed, or a fixture moved. An excursion that recovered indicates an intermittent fault, which the reference describes as "the hardest kind to catch and the most valuable to have caught." These are typical readings and not certainties, and they are looked for whether or not any alarm threshold was breached.